**Q: With 180+ connectors, how many tools does the AnythingMCP plugin list for Claude, and what are they called?**

The AnythingMCP listing in the Claude marketplace shows eight tools:

```
anythingmcp_describe_tool
anythingmcp_get_configuration_url
anythingmcp_get_workspace_guide
anythingmcp_list_connectors
anythingmcp_run_read_tool
anythingmcp_run_write_tool
anythingmcp_search_tools
kg_how_to_obtain
```

Seven of the names begin with the prefix `anythingmcp_`, and `kg_how_to_obtain` is the one exception. Two of the names contain "run": `anythingmcp_run_read_tool` and `anythingmcp_run_write_tool`. The count of eight refers to the tools that the plugin exposes to Claude. It is a separate figure from the 180+ ready-made connectors that AnythingMCP offers for business APIs such as weclapp, Etsy and Stripe.